When a complaint or allegation arrives and an attorney has to set up a privileged workspace for investigating it, Anthropic's claude-for-legal repository offers a skill intended for that moment. A harassment complaint filed against a manager is the kind of case its own example shows. The skill sits in the Employment Counsel plugin (`employment-legal`) under the name `investigation-open`.